**Walkthrough: how JetBrains rewrites an app with a Claude Fable 5 agent**

Long-running agentic-coding experimentation is a popular use of Claude Fable 5 at JetBrains, according to CTO Vladislav Tankov in an interview that Anthropic published on August 13, 2026. One such experiment joins two components.

1. **Generate specifications from the existing app.** The agent itself can produce them, based on the application as it stands.
2. **Implement from specifications.** An agent running Claude Fable 5 receives specifications in the form of text and images and builds the software they describe. JetBrains has it implement sophisticated IDE-like apps this way.

Chained together, the two steps let JetBrains rewrite an app from one runtime, framework or language to another. Tankov called the setup "nearly black-box."

In the same interview he reported separate evaluation results on how efficiently the model works. Claude Fable 5 took about 22% fewer steps than Opus 4.8 to arrive at a solution in JetBrains's tests, reaching working code with less trial and error. It also placed its effort better: on Java tasks, Opus 4.8 repeatedly tried to fetch outside resources that almost never help in JetBrains's environment, whereas Claude Fable 5 left them alone and used the code in front of it. Tankov said Claude Fable 5 shows better engineering habits more generally.

Asked about the roadmap, he said JetBrains expects models from LLM providers to keep becoming more capable. What matters now, in his view, is a "cockpit" for software development in which agents and people work together and people manage the process. JetBrains sees an opportunity to build products across the agentic software development lifecycle behind that cockpit, and Tankov predicted more and better shipped code for developers, a larger role for non-technical staff, and governance and return-on-investment clarity for organisations.